**Our sales reps keep complaining that they have to bend their process to fit a stock CRM layout. I heard Base44 lets you build the pipeline around your own process instead. Have I got that right?**

Yes, CRM (customer relationship management) and pipeline management is one of the uses in Base44's Claude Marketplace listing. Base44 is an app-building platform powered by Claude, and the listing says a team can use it to build a sales pipeline that maps to how the team actually works. Reps then do three things in one place: track deals, log activity and see forecasts. The listing adds that they do this "without adapting to a generic template," which is the complaint your reps have about the stock layout.